# Case study: a setup token left in a shared chat channel

An engineer at a Claude Enterprise organization notices the setup token for an MCP tunnel pasted into a busy chat channel. A token readable by others is enough to start the leak response. The tunnel isn't a research preview tunnel, and nothing else appears exposed, so the standard steps for one kind of token apply: revoke, then check certificates and tokens. Deploying new connect tokens is skipped, because that step is only for a leaked connect token.

The Owner opens the tunnel's page, looks under **Setup tokens**, and matches the entry by its partial **Token** value. **Revoke** is in the entry's three-dot menu. The first attempt fails and the second succeeds, so the response continues. A second failure would have moved the team to the procedure for a compromised MCP tunnel. A leaked connect token is revoked the same way under **Connect tokens**, with the consequence that every cluster or host using it disconnects until it receives a new one.

Revocation doesn't settle the matter. Up to the moment of the revoke, the token's holder could add or revoke a certificate authority (CA), and any CA added in that window remains active afterward.

The engineer supplies a list of the CAs that should be present. The Owner compares it with **Certificates** and checks each token. One certificate is used by no cluster or host, and no Owner recognizes it. Every CA the team has used has a recorded fingerprint, so the exception for an unrecorded CA, under which the Owner would revoke no certificate, doesn't apply. The Owner revokes the certificate and starts the compromised MCP tunnel procedure, which an unknown certificate or token requires whether or not it gets revoked.